Each entry in `items`, the list returned by the Anthropic Terraform provider's `anthropic_beta_claude_tag_slack_workspaces` data source, describes one Claude Tag Slack workspace through six read-only attributes. `id` is the workspace's identifier, while `created_at` and `updated_at` are timestamps. `settings` holds the workspace's settings. `slack` carries Slack's own identifier for the workspace. `sources` records, for each setting, the settings level that its value comes from.